**Three side projects around a wedding planning tool**

A wedding planning tool calls Claude through Amazon Bedrock. Its backlog holds three items: export seating charts as spreadsheets and itineraries as printable files, run budget calculations somewhere isolated, and try an API capability that is still in beta.

Moving to Claude Platform on AWS, which Anthropic operates, addresses each one:

- **Agent Skills** generate documents in PowerPoint, Excel, Word and PDF formats, covering the seating charts and itineraries.
- **Code execution** runs in a sandbox that Anthropic manages, which suits the budget math.
- **More Claude API beta features** become available by sending the `anthropic-beta` header.

The platform has feature limitations, so the specific beta should be checked against them. A team coming from InvokeModel or Converse also rewrites its requests and responses to the Messages API format.